Deal-level work in structured credit has its own group of tools in one Claude connector. Their names refer to search and detail (`DealSearch`, `DealDetail`), loans and bonds (`DealLoans`, `DealBonds`, `DealTopLoansSummary`), loss forecasts and commentary (`DealLossForecast`, `DealCommentary`), metrics and breakdowns (`DealNoteworthyMetrics`, `DealBreakdowns`) and a surveillance dashboard (`DealSurveillanceDashboardUi`). All ten belong to Morningstar Credit Analytics, Morningstar's listing in the Claude marketplace.